**Q: If I claim the API credits on my Max plan, will my Claude Code limits go up, or get cut to pay for it? And how do I check what's left to expire?**

Neither happens. The monthly Claude API credits included with Max, Ultra, and Team plans don't change your usage limits in Claude or in Claude Code. They also don't cover Claude Code usage.

To see the credits, open the Billing page of the linked organization in the Claude Console at `platform.claude.com/spending/billing`. The **Promotional credits** section there lists them with their amount and expiry date. Unused credits expire at the end of each billing cycle, or monthly on annual plans.